At https://aws.amazon.com/blogs/aws/introducing-claude-sonnet-4-5-in-amazon-bedrock-anthropics-most-intelligent-model-best-for-coding-and-complex-agents/ sits the AWS blog entry called "Introducing Claude Sonnet 4.5 in Amazon Bedrock". Its subject is the Claude Sonnet 4.5 model, and it introduced that model's availability on Amazon Bedrock. AWS published it, not Anthropic. Anthropic recommends it as additional reading for developers who use Claude on Bedrock's `bedrock-runtime` endpoint, which serves the `InvokeModel` and `Converse` APIs.